Nadia maintains a booking site built with the Aqua plugin from the Claude marketplace, and she has two requests this week. One is to reword a button, and the other is to add a whole waitlist system. She doesn't want a long process for the button, nor a rushed one for the waitlist.

`aqua-feature`, stage 6 of AQUA (AI-powered Quality & Unified Application Engineering), builds a feature or a change in an AQUA project, and it sizes the work first. A small change takes a lean path under Ponytail, one of the things the feature loop is built on alongside GitHub Spec Kit and security skills. A large feature's path includes research and at least 3 questions. If the waitlist is sized as large, Nadia should expect three questions or more.